Each Inference hooks frame, a request Anthropic posts to a Claude Enterprise organization's AI security server, precedes the action it governs. The prompt frame comes before inference starts. The tool call frame comes before any tool call in the model response runs. The file frame comes before the file is stored. For all three, Anthropic waits until the server responds with its verdict or the verdict timeout elapses. Tool call frames need **Validate tool calls** on, and file frames need **Check files** on.